The lifetime of the server certificate that an MCP tunnel proxy presents on Claude Platform (research preview) is adjustable at two moments: when the tunnel is initialized and when the certificate is renewed. In either case an unspecified lifetime comes out as 90 days, expressed as `2160h`. Choosing a different period means adding `--cert-duration` to `setup init` for the first certificate, or to `setup renew-cert` for a replacement.